**Can `/share` in Claude Code write its report to disk rather than sending it off to Anthropic?**

Yes, on Claude Code v2.1.299 or later. Set `CLAUDE_CODE_ENABLE_SHARE_BUNDLE` to `1`:

```bash
export CLAUDE_CODE_ENABLE_SHARE_BUNDLE=1
claude
```

With that in place, the `/share` command stores a local archive under `~/.claude/feedback-bundles/`, and the report doesn't go to Anthropic. The archive holds more than the report: the entire session transcript is saved in it as well. One limit applies in managed environments. Where your organization's policy has turned `/share` off, the variable gives you no way to re-enable the command.